To test his stop-job handler offline, a QA engineer named Kofi needs a realistic mock reply. He has guessed at flat strings for the stores involved and a single token total, and he wants the nested parts right.

The Claude API's Cancel a Dream endpoint returns a `BetaDream` object, describing an asynchronous job that reorganizes a memory store. In the endpoint's example response, the nested fields look like this:

```json
{
  "inputs": [{"memory_store_id": "x", "type": "memory_store"}],
  "output_behavior": {"type": "create_new"},
  "outputs": [{"memory_store_id": "memory_store_id", "type": "memory_store"}],
  "usage": {
    "cache_creation_input_tokens": 0,
    "cache_read_input_tokens": 0,
    "input_tokens": 0,
    "output_tokens": 0
  }
}
```

`inputs` and `outputs` are arrays of objects, `output_behavior` is an object with a `type`, and `usage` has four separate counts. Since the Dreams API is in research preview, Kofi's mock may need updating when shapes change.